Sunniva handles IT support at an architecture firm on a Claude Team plan. A designer reports that Claude Code used to ask for approval of the organization's settings and has stopped asking. The designer wants to know whether the settings still apply.

They do. Claude Code 2.1.316 changed how server-managed settings work for Team and Enterprise logins. These are the organization's settings that Claude Code fetches from Anthropic's API, and since that release the fetched settings apply without an approval prompt.

The change has a second part that Sunniva notes for future tickets: a stored copy of the settings that doesn't verify is refused. The missing prompt is expected behavior on Team and Enterprise logins running 2.1.316.